An array or a primitive can serve as a Model Context Protocol (MCP) tool's structured result just as an object can, provided the value conforms to the tool's `outputSchema`, the schema declared for its output. The result field that carries this value is `structuredContent`, and SEP-2106 (created 2026-01-06, Final) is the proposal that widened it from objects only to any such JSON value. Anything the protocol changed after finalization is found in the current MCP specification and its changelog.